Sofia, a mobile developer, is used to asking Claude to switch into a separate git worktree for each experiment. Since her team lead restricted where Claude may save files, Claude can no longer make that switch, and she wonders whether her installation is broken.

The installation is fine. Her team enabled this setting, which requires Claude Code v2.1.314 or later:

```json
{
  "permissions": {
    "blockWritesOutsideWorkingDirectories": true
  }
}
```

The main job of `permissions.blockWritesOutsideWorkingDirectories` is to make the `Write`, `Edit`, and `NotebookEdit` tools refuse paths outside the working directories. It has a further effect on worktrees: once the key is on, Claude Code either removes the `EnterWorktree` and `ExitWorktree` tools or refuses calls to them. Sofia may therefore see the tools missing from her session, or see a call to one of them turned down.